Suppose only one team's Slack channel should let Claude act with a certain credential. The channel has to stay private: were it public, any joiner would be covered, and public code channels, each devoted to a single piece of work, could receive the access when started from it. The credential must also be applied to that channel alone, not to anything wider. An admin then confirms the result in Claude Tag by reviewing the **Claude's access** table for the channel.